**Q: I just installed Anthropic's Small Business plugin. Where does the business pulse get its idea of what counts as red or green?**

The cutoffs come from a reference file in the business-pulse skill, `thresholds.md`, found at `small-business/skills/business-pulse/reference/thresholds.md` in the GitHub repository anthropics/knowledge-work-plugins. That file assigns red, yellow and green cutoffs to each section of the pulse, such as Cash & Finance, Revenue & Sales and Pipeline. The numbers in it are defaults for small and medium businesses, not fixed rules. Anthropic's file says to edit them so they match the owner's actual targets and plan, so a business with different goals is expected to change them.